**I push fixes to my Claude Code plugin marketplace pretty often and I'm tired of reminding people to update. Surely I can just switch auto-update on from my side?**

Not as the marketplace owner. The `marketplace.json` catalog you publish has no field that turns on auto-update for the people who added it. The switch sits in one of two other places:

- **With each user:** they run `/plugin` in Claude Code and turn auto-update on under **Marketplaces**.
- **With an admin:** they set `autoUpdate` in managed settings.

So you can either send your users the `/plugin` instructions or ask your organization's admin to set `autoUpdate` in managed settings.